**Claude Opus 5 was released in July 2026, so it should know about things from that June and July, right?**

Don't count on it. The release date of Claude Opus 5 (July 24, 2026) is later than its cutoffs. Its reliable knowledge cutoff, meaning the date through which the model's knowledge is most extensive and reliable, is May 2026. Its training data cutoff is May 2026 as well, so the two dates coincide for this model. Events from June or July 2026 fall after both. If later knowledge matters to your application, Claude Opus 5.6, the current Opus model, has a reliable knowledge cutoff of Oct 2026.